Marcus, a backend developer, wants proof that his Claude Code session's requests pass through the company's proxy. He has been guessing from network graphs, and he can't see his GitHub activity anywhere.

The self-hosted Agent Proxy's log answers this. It is JSON lines, written to standard error or to the file that `SELF_HOSTED_AGENT_PROXY_LOG_FILE` names. On the proxy's machine, as the proxy's account, his administrator looks for an `agent_proxy_forward_complete` line, which appears for each request that the proxy reads and finishes forwarding.

Two kinds of traffic are exceptions: GitHub traffic that the proxy relays, and WebSocket connections to the Anthropic API. A missing line for either doesn't show a fault, so Marcus tests with a different kind of request.